NumbersGame MCP Square, also written Numbers Game – Square, is a plugin listed in the Claude marketplace for accounting firms. It lets a firm work from Claude to book each client's Square point-of-sale activity into that same client's books, which can be kept in QuickBooks Online or Xero. The plugin also lets the firm manage the client's Square invoices and subscriptions. Its listing summarizes it with the line "Book your clients' Square sales into their books".